Tracking down a shipment delay is sequential for a freight broker's agent: the container number leads to the vessel, the vessel to the port, the port to the hold-up. To cut costs, the developer considers having a strong Claude model farm steps out to cheaper workers.

That is the orchestrator pattern, and this task is a poor match because it is one dependent chain. The same goes for work that fits in a single context and lacks a long cost tail, meaning few unusually expensive runs.

For such work, the orchestrator's model running alone at lower effort came out ahead in every case Anthropic measured on earlier models, namely the harder BrowseComp set and DeepWideSearch. Independent external work reports the same pattern. The broker's first experiment should keep one model and lower its effort level.